In-message changes let a Claude API conversation be adjusted through `messages` instead of through the top of the request. Three features offer this:

- Mid-conversation system messages replace a system prompt edit and keep the prompt cache.
- Per-message effort (beta) replaces a top-level `effort` change and keeps the prompt cache.
- Add, remove, or turn off tools (beta) lets a tool be added in a message.

Check which models support mid-conversation system messages and per-message effort before depending on either.